**Claude in Word and Outlook for legal teams**

Claude for legal teams works inside Word and Outlook, the applications where Anthropic says legal teams already draft and negotiate. There, Claude can review counterparty paper, meaning a contract drafted by the other side, against the team's own playbook. Its edits appear as tracked changes, and the lawyer does not need to leave the document to run the review.